A project in Claude keeps the files and instructions a person reuses in one place, and every chat started in the project uses them. An HR team might build one around the employee handbook, adding the handbook, leave addenda, an onboarding template, and instructions on how to answer. Other good candidates for an HR project are onboarding, a review cycle, or benefits enrollment. Once the project exists, new chats about that work should be started inside it.